**How can I tell if Anthropic is actually sending events to my organization webhook, or if it's switched off?**

Look at the `state` field on the endpoint object. In the Claude API its type is `BetaOrganizationWebhookEndpointState`, and it says whether deliveries are sent to the endpoint. There are only two values, `"enabled"` and `"disabled"`.

The field is part of the object returned when you create an organization webhook endpoint with `POST /v1/organizations/webhooks`. If it reads `"disabled"`, the `disabled_reason` field holds an explanation when Anthropic disabled the endpoint automatically. Organization webhook endpoints are in beta, need the `anthropic-beta: webhooks-2026-10-07` header, must be turned on for your organization by Anthropic, and aren't available with HIPAA readiness enabled.